# How to Connect GitHub Enterprise Server to Claude Code

These steps use the guided setup to connect a self-managed GitHub Enterprise Server (GHES) instance to Claude Code. GHES support is available for Team and Enterprise plans.

**Before you start.** You need the Owner or Primary Owner role in your Claude organization, plus permission to create GitHub Apps on the GHES instance.

1. **Open the settings.** Go to **Organization settings > Git providers** and find the GitHub Enterprise section.
2. **Start the guided flow.** Click **Connect**, or **Add instance** if an instance is already connected. Then select **Set up automatically**.
3. **Describe the instance.** Enter a display name of up to 20 characters and the GHES hostname, for example `github.example.com`. If the instance uses a self-signed or private certificate authority, paste the CA certificate into the optional field.
4. **Create the GitHub App.** Click **Continue to GitHub Enterprise**. Your browser goes to the GHES instance, where an app manifest (a pre-filled app configuration) is waiting. Review it and click **Create GitHub App**. GHES sends you back to Claude, and the app credentials are stored automatically.
5. **Install the app.** From the GitHub App page on the GHES instance, install it on the repositories or organizations that Claude should access. Starting with a subset and adding more later is fine.
6. **Enable Code Review.** Go to **Organization settings > Claude Ship** and enable Code Review for the GHES repositories with the same configuration as github.com. They then get the same automated pull request reviews as repositories on github.com.